**Where is the connection string for a backup test on Kubernetes?**

*Testing a backup of self-hosted Claude Managed Agents on Kubernetes. I need the database name and role, plus something to hand to `pg_restore`. Where do I find that, and do I paste it as is?*

Open the server values file and look at `migrate.database.url`. When that value isn't set, take `database.url` instead. The connection string names both the `<database>` and the `<role>` that the test uses.

It needs some edits before use. Remove any password, since the load command prompts you for it. If the string includes a certificate path, change it to a copy of the certificate on the machine where you run the command. For the load itself, also change the database name to `<database>_restored`, the second database that receives the test backup.